Does a custom prompt narrow what Claude sees while writing a conversation summary? It doesn't. With `instructions` set or omitted, everything in the conversation is read, previous thinking among it. Nor does asking for a summary bypass anything: the safeguards that govern your regular Claude API requests govern this one equally. Both properties describe the summarizer of on-demand compaction, the beta feature requested with the `compaction` parameter and the `compact-2026-09-04` header.